**Worked Example: A Screenshot-Heavy Run on Default Settings**

Consider a long task in the computer-use-best-practices quickstart from Anthropic's claude-quickstarts repository, a macOS reference implementation meant to run inside a disposable VM. The relevant defaults are these:

```
image_prune_min=3
image_prune_interval=40
autocompaction_trigger_tokens=150_000
```

**Growth.** Nearly every turn adds a screenshot of roughly 1,500 input tokens. By the README's figure, 30 turns leave about 45k tokens of image history, re-sent and billed on each API call. Prompt caching and image pruning are the demo's two controls on that cost.

**The pruning cycle.** The default `cfg.image_prune_strategy = "interval"`, implemented in `computer_use/formatters.py`, lets the kept-image count rise from `cfg.image_prune_min` to `cfg.image_prune_min + cfg.image_prune_interval - 1`. With the defaults, that is 3 up to 3 + 40 − 1 = 42. During those 40 consecutive turns the same old images keep the same placeholder text, so the request prefix is unchanged and the cache keeps hitting. The count then drops back, an event called a rollover, and the run pays for one cache write every 40 turns instead of one every turn.

**After the rollover.** The old screenshots are gone outright. A summary would have preserved more information, because it keeps a textual account of events, so the README advises holding `cfg.image_prune_min` high enough to leave the model the visual context it needs.

**At the trigger.** With `cfg.enable_autocompaction` on, crossing 150,000 total input tokens makes the server run a separate sub-call that condenses the conversation into a short summary block. The client discards everything before that block on the next turn.

The defaults are tuned so this run prunes before it reaches the trigger, while a screenshot-light run does neither. For consistently long, visual work the README suggests lowering `image_prune_interval`; for consistently short work, `image_prune_strategy="none"`.